**Q: I inherited a service built on Claude Opus 4.1, and I'm new to the Claude API. It declares a tool called `code_execution_20250522`. My job is to move the service to Claude Opus 5.6. Should I touch that tool while I'm in there?**

It's worth considering. `code_execution_20250522` is an earlier version of the code execution tool, and the suggested target when you migrate from Claude Opus 4.1 to Claude Opus 5.6 is `code_execution_20260521`.

Anthropic recommends this upgrade as something to consider. That makes it different from the text editor tool, where Claude Opus 5.6 accepts only `text_editor_20250728`. If your service declares both tools, the text editor change is mandatory, and the move to `code_execution_20260521` is a recommended upgrade that you can make in the same pass.